**400 error when marking an end customer with an eligibility list ID that used to work**

*Same `elst_` ID as before, same beta header, and now `POST /v1/user_profiles/{id}` fails. What happened?*

One cause is a retired version. Anthropic can retire versions of its zero data retention (ZDR) eligibility list, and the Claude API answers `400` when you mark an end customer's user profile with a retired version's ID. Match that customer against the newest version, then mark them using its ID. With the Python SDK, substituting your own profile ID and the newest list ID:

```python
client = anthropic.Anthropic()

profile = client.beta.user_profiles.update(
    "uprof_011CZkZCu8hGbp5mYRQgUmz9",
    policy_attestations={
        "efs_edc_20261119": {
            "type": "list",
            "eligibility_list_id": "elst_011CZkZEw1jJdr7oATSiWoB2",
        },
    },
    betas=["platform-efs-attestation-2026-11-05"],
)
```